Streaming a thinking summary serves the person who reads Claude's reply. On the Claude API, this pattern displays a summary of Claude's thinking as it arrives and then displays the answer, so people can see how Claude reached its result. A request opts in by setting `display` to `"summarized"` in the `thinking` parameter. Claude can skip thinking on a given request, and in that case the stream starts with the answer text.